Mateo, an event planner, remembers a phrase about a catering deposit somewhere in his OneNote pages. He asks Claude Desktop to find the page containing those words, and the wording alone doesn't locate it.

OneNote has no search over page text, so through the local Microsoft 365 connector Claude finds a page by its notebook, section, title, and date. Mateo gets further by naming the notebook and section and giving the title or date of the page. Two configurations rule OneNote out regardless of how he asks. It isn't available where `azureCloud` is `us-gov-high` or `us-gov-dod`. And if the connector's `managedMcpServers` entry has a `sensitivityLabels` list, which blocks content by sensitivity label, the connector refuses every OneNote page. Reading pages also needs `Notes.Read` or `Notes.Read.All`, on Claude Desktop 19.9903.0 or later.